**Which Claude Code settings take precedence**

Claude Code reads its settings from several scopes, and those scopes are arranged in a hierarchy. Precedence in that hierarchy goes to the settings an organization's administrator delivers, which are known as managed settings. For this reason, an MCP allowlist (`allowedMcpServers`) that is meant for enforcement belongs in a managed source, even though the key is accepted in any scope. Making the managed allowlist the only one that applies also requires setting `allowManagedMcpServersOnly` to `true` there; without it, users can broaden the list themselves.